**Research depth by threat level in the asset-comps skill**

The asset-comps skill in Anthropic's anthropics/life-sciences GitHub repository works in phases. Phase 2, Research, runs when `current_phase == "research"`, and its purpose is to gather detailed information on each competitor of the subject asset, the asset against which competitors are assessed. Effort is not spread evenly. Each competitor has a threat level, and the level sets the depth: Level 1 gets exhaustive coverage and Level 4 gets minimal coverage.

Two items are collected for every competitor regardless of level: a detailed mechanism of action, and the development stage and timeline.

Levels 1 and 2 cover marketed and late-stage competitors, and the skill asks much more about them. Efficacy has to be given as specific numbers, such as response rates, confidence intervals and p-values, for each pivotal trial, together with the population, line of therapy and comparator. Safety has to be given as incidence rates, since a note of "common AEs" (adverse events) is not enough. The skill also tells Claude to record dosing and route (dose, frequency and route of administration), limitations and unmet needs, commercial context from public filings if the product is marketed, and head-to-head data if any is available.

Level 1 competitors that share the subject asset's target get three further items: how their mechanism differs from the subject asset's, an assessment of the competitive threat, and timeline risk, meaning who is ahead.

Levels 3 and 4 cover early-stage competitors. Beyond the two items gathered for everyone, the skill seeks only mechanism differentiation and a key differentiator, the latter only if one is notable.